**Q: Something I keep wondering about Claude Managed Agents: our support agent makes the same mistake in every new session, even after a user corrects it. Is that a bug on my end?**

No, that is the default behavior. A Managed Agents session begins with a fresh context, and whatever state the agent accumulated disappears when the session ends. The user's correction lived only in that earlier session.

To carry it forward, use a memory store, a beta feature of Managed Agents. A memory store is a collection of text documents that you attach to a session, and it lets the agent keep information from one session to the next. Prior mistakes are one of the intended uses, along with user preferences, project conventions, and domain context.